Two automated options exist for noticing when a code change breaks Claude prompt caching. One is ongoing monitoring of the `usage` fields that Claude API responses return. The other is an integration test that submits an identical request twice and requires the later response to show cache reads. Both keep checking after setup, which a one-time look cannot do. The condition that the test enforces on the second response is:

```text
cache_read_input_tokens > 0
```